**Is MCP SEP review first come, first served?**

Not strictly. Formal reviews of SEPs (proposals to change the Model Context Protocol specification) take place at regular Core Maintainer meetings during the review window. Release managers build each agenda from the SEP review queue in this order:

1. Proposals ready for formal review come before pre-reviews, which are early feedback discussions.
2. Within each of those two groups, roadmap-aligned proposals come first.
3. Among proposals with the same roadmap alignment, the one with the oldest readiness date comes first.

Waiting time therefore matters only at the third step. Exceptions to the order can happen, and release managers record the reason for any exception in the queue.